Catering clients send two kinds of request to a menu tool built on Claude: "make a menu for our June dinner" and "swap the dessert on last week's menu". The developer wrote a single list of steps for both, and it fits neither kind of Word file well.

The conditional workflow pattern for Agent Skills on Claude Platform handles the fork. A Skill's instructions, kept in `SKILL.md` and read when relevant, have Claude determine the task type first and then follow the matching branch:

```markdown
1. Determine the modification type:

   **Creating new content?** → Follow "Creation workflow" below
   **Editing existing content?** → Follow "Editing workflow" below

2. Creation workflow:
   - Use docx-js library
   - Build document from scratch
   - Export to .docx format

3. Editing workflow:
   - Unpack existing document
   - Modify XML directly
   - Validate after each change
   - Repack when complete
```

The June dinner takes the creation branch. The dessert swap takes the editing branch, with validation after each change.